**Remote servers from older Claude Desktop versions ignore the SSH time limit**

Remote servers that come from Claude Desktop releases before 6.6395.0 disregard the unattended time limit that a Linux host sets in `/etc/claude-desktop-ssh/settings.json`. Even after the device updates, such a server lingers until you end it or a later Claude Desktop connection replaces it. You can spot one by what its log lacks: after connecting and waiting a minute, a search of the device's `remote-server.log` for `claude-desktop-ssh/settings.json` returns no line at all.